# Adalat AI's Work with Claude, Measured in Time

Adalat AI, a nonprofit that builds technology for Indian courts, put Claude to work on two fronts. Claude Code accelerates its internal engineering, while the Claude API powers a national WhatsApp helpline that delivers court case information directly to litigants. Anthropic's case study reports four durations, ordered here from shortest to longest.

**Under two hours: resolving a bug.** Bug resolution previously meant half-day investigations. The case study credits Claude Code in combination with test-driven development practices for a more robust codebase in which fewer issues reach production.

**2 days: integrating the Claude API.** This was the time needed to implement the integration for the WhatsApp chatbot.

**1 week: a first prototype.** The chatbot's first working prototype was operational within this period. According to CTO Arghya Bhattacharya, the hardest part of the implementation lay outside Claude. He listed integrating with India's fragmented court data systems, handling the WhatsApp Business API, managing multilingual flows, and building the case identification layer that sits upstream of the LLM (large language model). "Claude was the part that 'just worked,'" he said.

**30 days: a complete product.** Zero-to-One Initiatives, the organization's rapid prototyping arm, assigns one engineer with Claude Code to each initiative and runs 3 to 4 of them at once. Every initiative delivers a fully functional product within 30 days. Bhattacharya explained that this removes the stage of presenting mockups or designs, since court users can try a working product and respond with concrete feedback.